After an interview about her podcast-research agent, Noor wants to know which file to open to change the grading criteria and where the real identifiers end up.

Anthropic's launch-your-agent skill puts its output in `./my-agent/`. The rubric she wants is `outcome.md`. Beside it, `build-sheet.json` records every primitive decision with its rationale, `agent.json` / `agent.yaml` holds the agent config, and `environment.json` covers packages and networking. The event payload that starts a run, `user.define_outcome` or `user.message`, is in `kickoff.json`. A `deployment.json` with the cron schedule and initial events appears only for scheduled agents. `launch.sh` / `LAUNCH.md` lists the create calls in order.

As Claude Managed Agents objects are created, their real IDs accumulate in `IDS.env` under these names:

```
AGENT_ID
AGENT_VERSION
ENV_ID
SESSION_ID
MEMSTORE_ID
VAULT_ID
DEPLOYMENT_ID
```